**Do older Claude models get their own schema rulebook?**

*We're on Claude Opus 4.5, and I can't tell whether the usual structured outputs schema restrictions are meant for us.*

They are. The general JSON Schema limitations of structured outputs apply to Claude Opus 4.5, Claude Mythos Preview and all models versioned 5.5 or lower, with three differences:

1. Most keywords outside JSON Schema, such as OpenAPI's `nullable`, are accepted. Later models return an error for them, so avoid depending on them.
2. The output can differ in capitalization from an `enum` or `const` value.
3. `"$ref": "#"` is accepted outside `$defs` and `definitions`, yet Claude can't nest a value at that spot. You receive an empty or invalid value and no error.